During a tool-use loop on the Claude API, the assistant turn gets sent back in the next request, and editing or pruning it is a way to end up with a 400 `invalid_request_error`. One pitfall is a type filter that lets some content blocks through and leaves out others that are required. Two types must survive untouched: `thinking` and `redacted_thinking`. Return each of them just as the API produced it, and do not skip a block because its `thinking` field holds nothing.